Boston Consulting Group (BCG) forecast in Anthropic's 2026 State of AI Agents report that, with low-value experimentation in the past, 2026 will mark the shift to agents driving measurable impact on business results beyond coding. BCG said early successes had come from constrained agents, which are systems designed for specific, bounded tasks. Autonomous agents, it added, promise more scalability and flexibility and have the capacity to change how companies operate if built well.